**Read restrictions in the Claude Code sandbox**

Claude Code's sandbox limits which files sandboxed commands can reach. Two keys under `sandbox.filesystem` shape read access: one closes paths and the other opens them again.

`denyRead` blocks sandboxed commands from reading the paths it lists. Its typical targets are credential files that the default read policy would otherwise leave exposed. The value is an array of path strings, and any settings file accepts it: user, project, local or managed.

```json
{
  "sandbox": {
    "filesystem": {
      "denyRead": ["~/.pgpass"]
    }
  }
}
```

The key is unset by default. Sandboxed commands then keep the default read access, which already excludes common credential locations. For a credential file that must be protected yet remain usable through the sandbox proxy, `sandbox.credentials` is the setting to use instead of `denyRead`.

Entries accumulate, because Claude Code merges `denyRead` across every settings scope the session loads. Two exceptions limit enforcement. When `sandbox.filesystem.disabled` is `true`, which skips filesystem isolation, the entries are not enforced. On Linux and WSL2, the working directory and any paths granted write access stay readable even when they sit at or inside a listed path.

`allowRead` works in the other direction. It is also an array of path strings and also unset by default, and it re-opens reading for specific paths inside a region that `denyRead` blocks or that is hidden by default. A broad allowance does not cancel a narrower denial: an exact or wildcard `denyRead` entry stays blocked inside a broader `allowRead` directory.